**Q: I'm a research analyst curious about how investment managers split AI tools between investors and engineers. Which Claude products did T. Rowe Price's teams use, and for what?**

An article dated Sep 10, 2026 on Anthropic's Claude enterprise announcements page described two groups at T. Rowe Price. Portfolio managers and analysts were working with Claude and Claude Cowork on fundamental research. The firm's developers, meanwhile, were building investment tools with Claude Code. The article was titled "T. Rowe Price brings more of Claude to its investment process", and it reflects the firm's use as Anthropic reported it on that date.